A data analyst at a university is building a report on how staff pass tools to one another. For each grant of access she wants a column saying who handed it out, and she is unsure where that name comes from.

In the Claude Platform's beta organization API, each grant is a `BetaPluginShare` object. That object represents one share that the owner of a member-owned Plugin has given. Because the giver is the owner, the Plugin's `owner` is the member who gave the share. To fill her column, the analyst takes the `owner` of the Plugin and uses it as the giver for every share listed under that Plugin.

She gets the shares themselves from the List Plugin Shares endpoint, `GET /v1/organizations/plugins/{plugin_id}/shares`, supplying the Plugin's identifier as `{plugin_id}`.